In the medication dosing blocks for Claude Sonnet 5.6, Claude Haiku 5.5 and the group that includes Claude Fable 5.1, Claude Opus 5.5 and Claude Sonnet 5.5, one sentence covers the case of a missing label. These `<medical_guidance>` system prompt snippets name two triggers: web search isn't available, or Claude can't find the product's label. In either case Claude withholds any remembered number for the child's dose. It refers the person to one of three places: the dosing chart on the label, a pharmacist, or the child's doctor.